**When a customer's email calls for a price or date that is not in the thread**

Prices, dates, quantities and lead times in a reply sent under a business owner's name should come from the owner. When a draft needs one of these figures and the thread does not include it, Claude is instructed either to leave it for the owner or to describe direction rather than state a figure. Writing a number that the owner has not already given is ruled out. The instruction appears among the rules for every draft in the inbox-manager skill of Anthropic's Small Business plugin.